An environment variable sets the model for a grant-writing tool, and different nonprofits deploy it with different values. Before shipping Word export built on Anthropic's document package, the developer wants a startup check that rejects unsupported model names.

The package is an Agent Skill, a folder of instructions, scripts, and resources run through the code execution tool. Agent Skills through the API support 20 models across five families: three Fable, four Mythos, seven Opus, four Sonnet, and two Haiku. As a Python allowlist:

```python
SKILLS_MODELS = {
    "claude-fable-5-2", "claude-fable-5-1", "claude-fable-5",
    "claude-mythos-5-2", "claude-mythos-5-1", "claude-mythos-5",
    "claude-mythos-preview",
    "claude-opus-5-6", "claude-opus-5-5", "claude-opus-5",
    "claude-opus-4-8", "claude-opus-4-7", "claude-opus-4-6",
    "claude-opus-4-5-20251101",
    "claude-sonnet-5-6", "claude-sonnet-5-5", "claude-sonnet-5",
    "claude-sonnet-4-6",
    "claude-haiku-5-5", "claude-haiku-4-5-20251001",
}
```

Two IDs carry date suffixes: claude-opus-4-5-20251101 and claude-haiku-4-5-20251001. Since Skills depend on code execution, the model should also appear in that tool's API support section.